Cyera Agent Guardian, Cyera's control layer for Claude environments, is anchored in the data itself, according to Cyera's Claude Marketplace listing under the heading "Govern with High-Precision Data Context." It relies on classification that the listing calls industry-leading. The stated aim is for autonomous systems to operate strictly within their authorized business boundaries.